A real estate fund manager is considering a hotel group with a dozen properties. The consolidated totals look fine, but he suspects that two locations carry the rest and wants them compared side by side.

The datapack-builder skill, part of the Investment Banking plugin in Anthropic's financial-services GitHub repository, provides Tab 6, Property/Segment Performance, for this purpose. The tab is included only if applicable, and it gives a detailed breakdown by business unit, property or segment. The skill tells Claude to show revenue and profitability by segment, key metrics by location or product, segment-specific KPIs (key performance indicators) and comparative performance analysis. Because the tab mixes money and counts, it uses two formats. Revenue and EBITDA (earnings before interest, taxes, depreciation and amortization) are formatted consistently with the financial tabs, while operational metrics use number format.